Anthropic's outreach-composer skill, in the Small Business plugin, requires explicit approval per batch and per stage before anything is sent. Claude states what will happen and waits for a yes, as in this example:

```
4 messages to Dana Whitfield over 21 days, from ray@okonkwomechanical.com.
Queue it?
```

Approving message one is not approving messages two through four. The skill explains that email goes out under the owner's name to real customers and prospects, that there is no undo, and that a wrong send can cost a relationship the owner has spent years on.